**Q: Does the agent in riv2025-long-horizon-coding-agent-demo commit its generated app straight to `main`?**

It does not. The agent clones the base branch, `main`, then checks out a branch named `agent-runtime` and commits the generated code there. A post-commit git hook automatically pushes each commit to `agent-runtime` on GitHub. That push triggers the `deploy-preview.yml` GitHub Actions workflow, which updates the live preview served through CloudFront.

The branch is not permanent storage, because this command wipes it:

```
make reset
```

The repository itself, built for the AWS re:Invent 2025 demo, is archived and no longer maintained.